Before marking a filing as done, a solo general counsel wants to know where Claude gets her list of companies, which file it will change, and what she will see afterward.

The entity-compliance skill in Anthropic's corporate-legal plugin (repository anthropics/claude-for-legal) spells out each step. It tells Claude first to load the `## Entity Management` section, which holds the entity table, jurisdictions and registered agent, from this file:

```
~/.claude/plugins/config/claude-for-legal/corporate-legal/CLAUDE.md
```

Claude then routes to the mode matching her flag and reads and writes the tracker, the YAML file of filings and due dates, at this path:

```
~/.claude/plugins/config/claude-for-legal/corporate-legal/entities/compliance-tracker.yaml
```

After any update, the skill tells Claude to show a summary of the changes and the next action, so she can see what was altered and what comes next.